An observatory's night-log summarizer runs as service account `inference-worker` in the Kubernetes namespace `inference`, next to a dome-scheduling job that has no business calling the Claude API. The developer needs a way to admit the first and not the second.

A federation rule in Workload Identity Federation (WIF) matches claims in the pod's projected token. Kubernetes writes `sub` as `system:serviceaccount:<namespace>:<service-account>`, and `aud` holds the audience set on the projection. The summarizer's rule therefore uses:

```json
"match": {
  "subject_prefix": "system:serviceaccount:inference:inference-worker",
  "audience": "https://api.anthropic.com"
}
```

Adding a trailing `*`, as in `system:serviceaccount:inference:*`, turns `subject_prefix` into a prefix match. That form is appropriate only if every service account in the namespace should map to the same Anthropic service account, which is not true while the dome-scheduling job lives there.